# Questions About Slash Commands in Claude Code 2.1.299

Slash commands are the commands beginning with `/` that a user types in Claude Code, Anthropic's agentic coding tool. Version 2.1.299 added to or adjusted several of them.

**What do `/effort` and `/fast` do in agent view?**
They set what new sessions start with. Both commands became available in agent view in 2.1.299.

**What happens if one of them is typed without an argument?**
In agent view, a bare `/effort` or `/fast` now brings up a picker, and the same is true of a bare `/model`.

**What does `/usage` warn about?**
The release added `/usage` warnings on four subjects. They are max effort, workflows, always-on context and large tool results.

**How does a user get skills back after a conversation has been compacted?**
The command for that is `/reload-skills`, which re-sends the full skill list to Claude.

**What did 2.1.299 change about `/reload-skills`?**
The changelog lists it as an improvement to what the command says. The command now states that it re-sends the full skill list to Claude, which is the way to recover skills after compaction.